**Claude in Chrome: performance issues**

Claude in Chrome, the extension that lets Claude work in the Chrome browser on paid plans, has two suggested remedies for performance issues. The first is closing unnecessary tabs, which frees up browser resources. The second concerns the request itself: consider breaking a complex task into smaller steps.